**ticket-deflector: inline data-gap notices**

ticket-deflector, a skill in Anthropic's small-business plugin, tells Claude to put a notice about missing data inside a customer reply draft, at the exact sentence where it matters. Its example is:

> Hi Sarah, thanks for reaching out. I've looked into your order *[Note: No PayPal transaction found for this email — verify order ID before sending]* and want to get this sorted.

The approach it rejects is drafting as if all data were available and adding a footnote at the end. With the notice inline, the owner sees the problem before clicking send.